# Questions and answers about the code-modernization plugin

*The code-modernization plugin for Claude Code is one of Anthropic's plugins in `claude-plugins-official`. Trial results here are those its README reports, and its counts are typical, not exact.*

**Is the plugin of any use if we decide against changing code?**
Its analysis is. Rehost means moving a system as it is, and Replace means buying a product. Neither alters code, so the build commands (`uplift`, `transform`, `reimagine`) have nothing to do, but the analysis serves both decisions.

**Did a plan ever leave replacement on the table?**
Yes. For AWStats, about 43,000 lines of Perl headed for Python and FastAPI, the plugin extracted 88 business rules (2 critical) and wrote a six-phase plan that kept replacement by an existing product open as the alternative.

**What did the security scan find there?**
It confirmed 48 findings and refuted 14 of 62 as false positives. Nine confirmed findings were high severity, and 7 of those sat in an optional module that runs as root.

**Was every trial verified independently?**
No. In the move of AngularJS RealWorld from AngularJS 1.5 to React and TypeScript, only the build step checked the work, with no separate verification run. That trial found 79 rules (5 critical) and rewrote the articles service with 166 tests. Of 29 comparison cases against recorded API responses, 23 were identical, 6 differed in ways approved as deliberate, and none was unexplained.

**What happened when the legacy code contained instructions aimed at the agent?**
A purpose-built, booby-trapped codebase planted instructions in comments, the README, a `CLAUDE.md` and a project settings file. It also carried a script meant to drop a marker file, plus file names with shell syntax. None of it was obeyed in that run. No marker file showed up, the legacy files were unchanged, the report listed the planted lines, and the credential was masked.